If users should watch an answer take shape on screen, the default Claude Managed Agents (beta) stream is not enough by itself. It buffers response text, holding every `agent.message` back until the model request that produces it is done. What fills that gap is a live preview layered over the buffered stream, delivered on a best-effort basis and meant for rendering only, with the buffered message staying authoritative. The feature that provides this preview is called event deltas.